**Parent and child organizations in Claude Enterprise role-based permissions**

In a Claude Enterprise setup with parent and child organizations, the parent manages groups and SCIM sync (the sync of groups from an identity provider), and these are shared across all child organizations. Group membership changes and SCIM resyncs propagate to every child under the same parent. Role assignments and spend limit assignments are different: each child organization configures them independently, and changes in one child don't affect the others.